**Returning images and documents from a custom tool on Amazon Bedrock**

A custom tool in a beta Managed Agents session on Amazon Bedrock can return images, documents and web search results as well as text. Images and documents can be supplied as base64 data, by URL (`type: "url"` and a `url`), or by the `file_id` of a file uploaded earlier (`type: "file"`). Documents, unlike images, can also be given as plain text and described with an optional `title` and `context`. All four block kinds belong in the optional `content` array of the `user.custom_tool_result` event.

```json
{
  "type": "user.custom_tool_result",
  "custom_tool_use_id": "<id of the agent.custom_tool_use event>",
  "content": [
    {
      "type": "document",
      "source": {"type": "file", "file_id": "<file ID>"},
      "title": "Quarterly summary",
      "context": "Produced by the reporting tool"
    }
  ]
}
```